**Q: My customer's CFO has the Billing role but isn't an Admin. Can she approve our app, or do we have to chase down an Admin?**

She can approve it. Linked billing, the beta feature that lets a customer's Claude organization pay for your app's Claude API usage, accepts approval from a member with either the Admin or the Billing role in the organization being linked. Members without one of those two roles can't link the organization.

The account matters as well. The approval page on `auth.claude.com` works with whichever Claude account is signed in to the browser and offers only that account's Claude organizations. She needs to be signed in with the account that holds her Billing role for the organization to be offered.